A chat bot posts each scheduled job's result to the team channel of a cooking-class marketplace, and its author needs to know which values the Access Transparency check produces and how to get them in a parseable form.

`axt-verify`, Anthropic's verifier for the transparency log (beta), reports the log's origin, the tree size and root hash of the checkpoint it verified (a checkpoint is the signed statement that commits to the log's entries), and the tree size that the append-only check started from. It also counts events by outcome: Verified, Pending, Not logged and Failed. Verified means that a leaf rebuilt from the served event is committed at the event's index in the signed log.

For the bot, pass `--json`. The same report then arrives as one JSON object on each line.